**Adding refusal fallback to an existing tool runner loop. Anything to change first?**

*The loop works fine today with default settings. I'm about to register the middleware on the client.*

Yes, one thing: turn off the thread. The Claude SDK tool runner uses a message thread by default, and a thread is bound to one model. The client-side refusal fallback middleware (beta) retries a refused request by swapping `model` for an entry from your list while keeping `thread` in place. In a threaded run, the retry of a continue request therefore fails with `thread_fingerprint_mismatch`.

The middleware retries only on `stop_reason: "refusal"`, so the problem can stay hidden until a continue request is actually refused. With the thread off, requests go out without `thread`, which is the form the middleware needs.